**One hire, stage by stage, with the Greenhouse connector for Claude**

The Greenhouse connector lets Claude users search, analyze and update candidates, applications, jobs, interviews, scorecards, offers and more by asking in plain language. It runs on the official Greenhouse MCP server, which links Claude to a Greenhouse recruiting workspace. The capabilities that its Claude marketplace listing describes can be arranged along the course of a single hire.

1. **The role is set up.** Claude can create and update jobs, openings, hiring teams and job posts, including post locations. It can also review the interview plan and job boards of each job.
2. **Applications enter the pipeline.** Every application is visible to Claude by job and by stage, and Claude can convert prospects.
3. **Interviews are arranged.** Scheduling and updating interviews are both supported, and Claude can see interviewers and interview kits.
4. **Feedback is recorded.** Scorecards and their answers can be read or created through the server.
5. **Decisions are applied.** Claude can move candidates forward or reject them with the right reason. A rejection can be reversed, since the server also supports unrejecting.
6. **An offer is prepared.** Claude can create and update offers, run approval flows, and manage approver groups.
7. **The outcome is logged.** Recording hires is part of the applications and pipeline capabilities.

The listing itself groups these actions by record type, under the headings Jobs and job posts, Applications and pipeline, Interviews and scorecards, and Offers and approvals.